Building a governed agent from a prompt written in natural language, and receiving a suggestion for which model and harness suit it best, is what one feature in the Claude Marketplace offers. The feature is Runlayer Agents, part of the Runlayer platform for AI security and enablement, which is powered by Claude. The suggestion of model and harness comes from Runlayer itself.